**The self-test is only as good as its route**

`drop_block_probe.py --self-test`, the Python wiring test for preserved thinking, answers a question about one network path: does the Claude API check replayed `thinking` blocks for requests that arrive this way? A gateway or proxy between the harness (the code that builds and sends requests) and the API can drop the `anthropic-beta` header or the `block_binding` field, and the check then does not run. Send the self-test along the same path that production requests use.